Step 30, named cli-external, of the `validate-plugins` action in anthropics/claude-plugins-community clones each external plugin at its pinned SHA. When the entry ships a `plugin.json`, the step runs `claude plugin validate` against it and is exactly as strict as the CLI, so extra keys fail. Entries marked `strict:false`, which are skills-only, may have no `plugin.json`. For those, the step synthesizes a minimal manifest that mirrors how the marketplace loads them and validates that manifest instead of failing because one is missing.